**Why a token shows as "Untracked" against TRES Finance**

When DeBank reports a token that TRES Finance does not track, there are two explanations on offer: the token lives on a chain that has not been configured in TRES, or it is a small dust amount. The first case arises because DeBank's `all_token_list` spans all chains. Both explanations, and the "Untracked" label itself, come from tres-asset-balance-validation, the balance-checking skill of the TRES Finance plugin for Claude Code.